`@anthropic-ai/vertex-sdk`, Anthropic's library for the Claude API via Google Vertex AI, supports TypeScript 4.5 or later. It also supports seven runtimes:

- Node.js 18 LTS or later, limited to versions that are not end-of-life (non-EOL)
- Deno v1.28.0 or higher
- Bun 1.0 or later
- Cloudflare Workers
- Vercel Edge Runtime
- Jest 28 or greater with the `"node"` environment
- Nitro v2.6 or greater